Noor teaches an evening coding class and shares a starter project with her students. She wants stray logging statements to produce a reminder while the edit still goes through, but she wants forced recursive deletes stopped outright.

Rules in the hookify plugin, part of Anthropic's claude-plugins-official repository, offer both behaviors through the `action` field. The value `warn` shows the rule's message and allows the operation. The value `block` prevents the operation, or stops the session. When a rule has no `action` line, it warns, because `warn` is the default.

Noor's logging rule can leave the field out or state `action: warn`. Her delete rule has to say `block` explicitly:

```markdown
---
name: block-dangerous-rm
enabled: true
event: bash
pattern: rm\s+-rf
action: block
---

Recursive deletes are blocked in this project.
```